A developer at a small wealth firm is adapting an AI workflow that prepares client reviews, and she wants to know how it should decide whether a firm system can be reached at all. The `/pre-meeting` skill in Anthropic's Claude for Financial Advisors plugin settles this by pointing Claude at its own tools. A system counts as connected and callable when its tools appear in Claude's tool list, or when they come back from a `ToolSearch` run on the system's own name.

The search matters because some sessions hold a system's tools back until `ToolSearch` loads them. In such a session, the skill has Claude search by name for every data source whose tools aren't already listed. In a session that offers no `ToolSearch`, nothing is held back, so the tool list is every tool Claude has.